**Measured everything on Claude Mythos 5 last quarter. Do those numbers survive a switch to Claude Fable 5.2?**

They do. Both models use the tokenizer that arrived with Claude Opus 4.7. A tokenizer is what splits text into the tokens that get counted, and six models have this one in common: Claude Fable 5, Claude Fable 5.1, Claude Fable 5.2, Claude Mythos 5, Claude Mythos 5.1 and Claude Mythos 5.2. A given prompt counts the same on all six, so an `input_tokens` value from the token counting endpoint for any one of them applies to the remaining five. The carry-over stops at models released before Claude Opus 4.7. Compared with those, the same prompt counts roughly 30 percent higher on these six, with the exact increase depending on the content.